A team building an escape-room hint generator saves Terraform plan files so that colleagues can look over each change. One developer suggests pasting the API key straight into the provider settings, since that would make the configuration run anywhere.

That would expose the key. Whatever is written in the Anthropic Terraform provider block also ends up in plan files, so neither a key nor a token belongs there. The block can refer to a credential by profile name, which holds no secret. Inside `provider "anthropic"`:

```hcl
profile = "hints"
```

For the Claude API, a person at a terminal gets such a profile from `ant auth login --profile hints`. A pipeline uses a Workload Identity Federation profile saved as `configs/<name>.json` in the configuration directory. With `profile` set, the block ignores every other credential in the environment.